**Test plan: verifying that a chat backend survives a Claude model switch**

This plan covers a backend that lets users pick a Claude model per message. The models under test, Claude Fable 5.1 and Claude Opus 5.5, both have preserved thinking, the feature that determines whether a thinking block resent from an earlier turn is usable.

**Test 1: round trip.** Use one stored history throughout and vary only the model ID.

1. Send messages 1 and 2 to Claude Fable 5.1, collecting thinking blocks 1 and 2.
2. Send everything plus message 3 to Claude Opus 5.5. Expect success: it does not read blocks 1 and 2, and it writes block 3.
3. Send everything plus message 4 to Claude Fable 5.1. Expect blocks 1, 2 and 3 all to be read.

**Test 2: history integrity.** Assert that the payload in step 3 still holds blocks 1 and 2. The API does not alter your messages, and its drop in step 2 is not treated as an edit to the conversation, so the only way those blocks vanish for good is a deletion in backend code. Fail the test if the backend strips thinking or forks the history by model.

**Test 3: thinking type.** Confirm that the request's thinking type is accepted by the model being switched to. An unaccepted type returns a 400 error.

**Test 4: stable prefix.** Compare the system prompt, tools and earlier messages before and after the switch. A difference fails the prefix check, which can return a 400 error.

If test 1 returns a 400, investigate tests 3 and 4. A block that the new model can't read never causes an error; Claude just answers that request without the reasoning.